**Q: Could someone post a working curl command for dropping a workspace from a telemetry destination? I'm calling the Claude API directly with an API key.**

This command calls the beta Remove a Telemetry Destination Workspace endpoint at `api.anthropic.com`:

```bash
curl https://api.anthropic.com/v1/organizations/telemetry_destinations/$DESTINATION_ID/workspaces/$WORKSPACE_ID \
    -X DELETE \
    -H 'anthropic-version: 2026-10-21' \
    -H "Authorization: Bearer $ANTHROPIC_API_KEY"
```

Set `DESTINATION_ID` to the destination's `tdst_...` ID and `WORKSPACE_ID` to the `wrkspc_...` ID that you want off the destination's workspace list. The API key travels as a bearer token in the `Authorization` header.

Before running it, look at the list type. Removing the workspace from an `include` list stops its spans from reaching the destination, while removing it from an `exclude` list starts them.